A bookkeeper finds that his nightly invoice-sorting job in Claude Desktop started on time but stopped partway and sat there until morning. His office recently moved the app to the Enterprise Admin Console with automatic import on, which copied his scheduled tasks into the organization.

The cause is a missing permission mode. Only tasks that ran on Auto or in bypass permissions mode can arrive on **Auto**, and only when their tab (Claude or Code) offers Auto at the time the device migrates. Any other task, and any task whose tab doesn't offer Auto, arrives without its permission mode. Until the user sets the mode again, a run that needs an approval waits for them.

The bookkeeper needs to set the permission mode again on the migrated task. "Always allow" choices in scheduled tasks don't migrate either.